**Permitting a recurring action without losing built-in rules**

A staging deploy that Claude runs regularly can be stopped by Claude Code's auto mode classifier, which checks tool calls instead of prompting you. To allow it going forward, write a sentence describing the action and store it where the classifier reads settings, normally `~/.claude/settings.json`. Keeping the built-in rules requires `"$defaults"` alongside your sentence. Both go in the `autoMode.allow` list:

```json
{
  "autoMode": {
    "allow": [
      "Deploying `my-app` to staging is allowed",
      "$defaults"
    ]
  }
}
```